Before swapping your work computer for a new one, talk to IT, because your conversations won't appear on the new machine by themselves. Deleting them is also permanent, as the device holds the only version. The exceptions are SSH remote sessions and any export or copy someone made. This is how on-device history works in Claude Desktop on 3P, Claude Desktop running on a third-party provider.